Adding `expected_content_sha256` to a `memories.delete` call makes the deletion conditional. The parameter applies to Claude Managed Agents memory stores (public beta), in which each memory is a text file that persists across sessions and has a `content_sha256` value. In this Python example, the hash comes from a memory object `mem` fetched earlier:

```python
client.beta.memory_stores.memories.delete(
    mem.id,
    memory_store_id=store.id,
    expected_content_sha256=mem.content_sha256,
)
```